**Q: Small company, just a Claude Console account, nothing above it. Can we use the Compliance API at all?**

You can query its Activity Feed (`GET /v1/compliance/activities`). An organization like yours, a Claude Console organization with no parent organization, is called standalone. It cannot create a Compliance Access Key, so any troubleshooting step that says to make one does not apply to you.

Use a Console Admin API key (`sk-ant-admin01-...`) instead, and watch the timing: the key must have been created while the Compliance API was enabled for your organization. A key made while it was not enabled lacks the `read:compliance_activities` scope and gets a 403 `permission_error` from the Activity Feed.